A small game studio hosts its multiplayer backend on a Kubernetes cluster that it manages itself. One pod calls Claude to generate quest dialogue. The developer wrote a script that copies a credential into the pod at deploy time, and he wonders whether the identity the cluster already gives the pod could replace it.

It can. With Workload Identity Federation (WIF), workloads authenticate to the Claude API using short-lived tokens from their own identity provider. For self-managed Kubernetes clusters, those are projected service account tokens, which are native to the cluster.

The choice of route depends on whether the cluster runs SPIRE, the open-source SPIFFE workload identity implementation. This studio's cluster doesn't, so projected service account tokens fit, following "Use WIF with Kubernetes" at https://platform.claude.com/docs/en/manage-claude/wif-providers/kubernetes. Pods on a cluster running SPIRE Agent can instead present JWT-SVIDs, the signed identity tokens SPIRE issues.